**Planning effort for a self-hosted sandbox on Google Cloud**

Budget for custom development and plan without memory stores if your Claude Managed Agents (beta) tools will run in a self-hosted environment on Claude Models on Google Cloud (Anthropic managed). Memory stores are unsupported for self-hosted sessions on that platform. Nothing ready-made serves the work queue either: the Python, TypeScript and Go SDK helpers are out, as is `ant beta:worker`. What remains is a worker of your own making, built on direct calls to the Environments Work endpoints.